Anyone exposing a native C++ library to .NET has to decide how to configure the project and how to release native objects. The partner-built Zoom plugin's Video SDK Windows guide says to build a C++/CLI Class Library with `/clr` turned on, keep native includes in `.cpp` files only, and use `void*` in the `.h` headers. For lifetime, it asks for both a destructor (`~`) and a finalizer (`!`), and for native objects to be deleted in reverse order of creation. These rules are part of its Complete Wrapper Checklist, which applies to any native C++ library.